To find out whether an uploaded Claude Files API file will expire, C# code looks at the `ExpiresAt` property of its `FileMetadata`, where `null` means no expiry. Make the request through `client.Files` without a beta header, which needs Anthropic C# SDK 12.41.0 or later. The response differs under the `files-api-2025-04-14` beta header: the field comes back only for files that were given an expiry.

```csharp
// meta is the FileMetadata from client.Files.Upload
Console.WriteLine(meta.ExpiresAt);
```